**Deployed in one region, entered another**

A region or AWS account ID typed differently from where you deployed can only be corrected by deleting the storage destination and connecting a new one. The same step, plus a new bucket name and the dialog's own file, applies if you deployed a setup file copied from elsewhere, whose role names the test may not find. Also confirm that AWS setup completed. For Enterprise Frontier Safeguards (EFS, beta) buckets without fixed role names, or that passed **Test setup** before, these checks come first after "Anthropic could not assume the verify role".